Write actions are the part of Claude's Microsoft 365 connector that changes things, such as sending mail or updating a file. Who controls them depends on the account. With a work or school account, your administrators decide whether you have them, and an Owner or your Microsoft administrator is the person to ask if Claude can't take an action you need. With a personal Microsoft account, supported on Free, Pro, Max, and Ultra plans, write actions in Outlook and OneDrive are available once you connect. Per-user limits apply to write actions.